**I assumed the three section files in the clinical-trial-protocol skill each hold four of the 12 sections. Is that how it's divided?**

No, the split is uneven. In the clinical-trial-protocol skill from the healthcare plugin in Anthropic's anthropics/healthcare repository, the 12 protocol sections are spread across three waypoint files (the per-step output files in the `waypoints/` folder) as six, two and four sections:

- `02_protocol_foundation.md` comes from Step 2 and holds Sections 1-6.
- `03_protocol_intervention.md` comes from Step 3 and holds Sections 7-8.
- `04_protocol_operations.md` comes from Step 4 and holds Sections 9-12.

Only the operations file has four sections. Step 5 later joins the three files in that order to produce the full protocol, `waypoints/protocol_complete.md`.